A computer science student has just added a code-navigation plugin to Claude for a group project and is unsure what comes next. Does he need to switch the tools on, and how should he phrase requests?

With the Serena plugin, no extra step is described: once it is installed, Claude gains its semantic code tools automatically. He then asks Claude in ordinary language to find where a symbol is defined, locate references across the codebase, or make a targeted edit. A symbol here is a named element like a class, function or method. Serena's listing in the Claude plugin marketplace gives these example prompts:

- "Find all references to the UserService class"
- "Show me where the authenticate function is defined"
- "Insert a logging statement after the validateInput method"

He can substitute names from his own project.